Error handling in a podcast-transcription service's sync job is a single catch-all that retries instantly, so a failed fetch of Anthropic's CSV of qualifying companies turns into a burst of failures.

The CSV is the zero data retention (ZDR) eligibility list. It comes from two beta requests on the Claude API (`platform-efs-attestation-2026-11-05`): one finds the newest version, and one downloads its file. Each status code calls for a different response:

- **429 on download:** an organization can download up to five times a minute. Past that limit, wait 60 seconds.
- **404 on download:** find the newest version again and use its ID.
- **403 on either request:** the credential lacks the required role, which is developer or higher.
- **503 on either request:** try again.

The job should also download once per version instead of once per end customer.